Before leaving for lunch, Marcus gives Claude Code a long refactor of his restaurant's ordering app. When he returns, the work has stopped a few minutes in, waiting for him to approve a tool call. He would prefer that Claude Code refuse the call and keep going.

The `permissions.denyInsteadOfPrompting` setting, added in Claude Code 2.1.319, does that. A permission prompt is the question Claude Code shows before a tool call that needs approval. Under this setting, a tool call that would wait on such a prompt is denied, and the turn continues.

The setting covers terminal sessions, subagents and teammates, so a subagent working on part of Marcus's refactor doesn't stall at a prompt either. It does not approve anything: calls that would have prompted are denied, not run.